**The Request higher limits button**

**Request higher limits** is a button on the Claude Console **Rate limits** page for Claude Platform on AWS. Unlike viewing the limits, which bypasses IAM action checks, the button is subject to them. `ListAccountRateLimitIncreaseRequests` makes it visible, and the Admin role is required too. `CreateAccountRateLimitIncreaseRequest` allows the request to be sent. Neither action has a public API route. Each is account-scoped: a statement with a workspace ARN as its resource does not grant it, so use `Resource: "*"`.